The `read:compliance_activities` scope grants read access to the Activity Feed in Anthropic's Compliance API. Any key that has the scope can read organization-wide activity events. The feed works with Compliance Access Keys, which are created in claude.ai, and with Console Admin API keys, which are created in the Claude Console. The events are returned by this endpoint:

```
GET /v1/compliance/activities
```